**Why doesn't Claude Haiku 5.5 think before a tool call I force?**

*I set `tool_choice` to a specific tool and left adaptive thinking on. The response goes straight to the call with no reasoning. Can I get it to think first?*

Forcing the call is what removes the thinking. When `tool_choice` is `any` or names a particular tool, Claude Haiku 5.5 skips thinking, and the tool call is the first thing in the response.

To give the model room to think before it acts, stop forcing the call and send this instead:

```json
"tool_choice": { "type": "auto" }
```

Since the parameter no longer forces a call, state in your prompt when Claude Haiku 5.5 should use the tool.